**Automation, remote server and log tools in the Files.com MCP connector**

The Files.com MCP connector, an integration that brings a Files.com site into Claude, has tools named for automations, remote servers and logs. `Find_Automation` and `List_Automation` refer to automations, and `Find_Remote_Server` refers to remote servers. Two further tools, `List_Action_Log` and `List_Api_Request_Log`, are named for the action log and the API request log.